**A few people on my team burn through their Claude allowance in the first weeks while others barely touch theirs. Does Claude Enterprise have anything for that?**

Pooled group budgets address that pattern. A pooled group budget gives a group one shared monthly budget, so people who use Claude heavily are less likely to hit an individual limit early in the month while others leave budget unspent. Anthropic announced the feature as generally available for Claude Enterprise on October 28, 2026, noting that availability varies by configuration. The claim is "less likely" rather than never, since member limits continue to apply alongside the shared budget.